When a Microsoft Graph write of a per-user Claude Office add-in attribute fails, the cause can be read from the status code. If the account signed in with `az login` does not have `User.ReadWrite.All`, the admin has to re-consent or switch to an admin account, and this case shows up as a 403. If the user's UPN (for example `bob@acme.com`) was entered incorrectly, the response is a 404.